# Code review: adding a worktree-isolated subagent to a Claude Code project

The pull request adds this file to `.claude/agents/`:

```markdown
---
name: refactorer
description: Applies mechanical refactors across many files
isolation: worktree
---

Apply the requested refactor across every affected file, then run the tests
and report the results.
```

**On `isolation: worktree`:** Approved. The field runs the subagent in its own git worktree, a separate working directory and branch, so parallel edits don't conflict. For a one-off, asking Claude to "use worktrees for your agents" does the job without a frontmatter change.

**On the claim that checks cover only the top-level session:** They go further. A subagent in its own worktree carries Claude Code's isolation checks, as does any subagent spawned from an isolated session, interactive or background. They apply to the repository Claude Code was launched from and to the main checkout a linked worktree comes from. A blocked call shows up to Claude as a tool error naming the worktree and explaining how to proceed.

**On "it can't touch the main checkout":** Please reword the description. A `cp` or a shell redirect can still write there, and so can git inside a script or with a path computed at run time. Permissions and sandboxing settings still apply to those commands.

**On relying on the worktree's `CLAUDE.md`:** That won't take effect. The subagent's starting instruction files come from the main conversation. Under the default `.claude/worktrees/`, it doesn't load the worktree root's `CLAUDE.md` or `.claude/rules/` as it reads files, even when the branch's copies differ.